**Typefully: team comments on drafts**

The Typefully integration for Claude covers teamwork as well as writing and scheduling. Its marketplace listing puts the capability this way: "Collaborate with your team: add, reply to, and resolve comments on drafts." A user with the Typefully social media scheduler connected can therefore ask Claude for any of those three comment actions on a draft.